**I assumed a company as deep into AI as Block would have the model itself police every action. Isn't that how their guardrails work?**

Not mainly. Bradley Axen, Head of AI Capabilities at Block, said in an interview with Anthropic published October 8, 2026, that Block tries to get as much as possible out of the model loop. Many of its security guardrails are cheap, efficient checks that run with no model involvement, and Block builds them into the interfaces people use to do their work. Some are as simple as a regex, meaning a text pattern match. Axen added that smaller classifiers are increasingly part of the picture as well.